The body of a StockPilot solution pull request needs the attendee's own answers, so Claude is told to collect them before running any git command. It asks which subagent approach the attendee picked for cycle 3 of the workshop, which part was hardest, and what single thing they would change. Claude may pose these through AskUserQuestion or simply ask in conversation. The instruction is the first step of the `submit-solution` skill in anthropics/cwc-workshops.